A row labeled "Private project" in a Claude spend export stands for a private project whose name is hidden in that report. The real name remains visible in the Compliance API, the Analytics API, and the Analytics dashboard. The export comes from "Export CSV" at Organization settings > Usage > Spend by project, where Claude Enterprise organizations in the project tags beta pick a tag in "Group by" and filter by "Period" and "Product." Today's usage isn't included, because figures stop at the end of yesterday in UTC.